High confidence in a pose other than the designed one counts as failure, so a binder–target complex needs re-prediction from sequence by a predictor outside design and scoring, preferably two, over several seeds. Examples include AF2-multimer, Boltz, Chai and Protenix/AF3-class tools. Both confidence (ipTM, interface pAE, ipSAE) and pose agreement (DockQ, interface RMSD, binder RMSD) are recorded. If a single independent predictor exists, it gets more seeds and dossier section 1 is labelled "single-predictor"; if none exists, that is stated and checks A2, A3, A5 and A9 use the design-time predictor, marked not independent. Anthropic's binder-gauntlet skill calls this check A1.